Claude Code for GitLab CI/CD (currently in beta) can be tested once the Claude job is in `.gitlab-ci.yml` and the `ANTHROPIC_API_KEY` variable has been added. One way is to run the job manually from **CI/CD** → **Pipelines** in GitLab. The other is to trigger it from a merge request (MR), which lets Claude propose updates in a branch and open an MR if needed.